One constant named `MAX_TOKENS_ALLOWED` sits in the config file of an aircraft maintenance manual reader, and it is applied to every Claude model the app can call. After a model switch, nobody knows whether the number is still right.

The limit in question is the context window, which holds the conversation history plus the new output Claude generates. Its capacity depends on the model and goes up to 1M tokens. Most Claude models have the 1M-token window, while others have 200k tokens, so a single shared constant can be wrong by a factor of five.

The fix is to store the limit per model. The "All models" table in the Claude Platform documentation lists both the context window and the output limit of each model, and the developer can copy the two values from there for every model the app uses.